"No silent supplement" is a rule in the `/oss-review` skill of Anthropic's claude-for-legal ip-legal plugin. If the configured legal research tool returns few or no results for a rule the memo needs, Claude is told to report what was found and stop, and not to fill the gap from web search or model knowledge without asking. It offers four options: broaden the query, try a different research tool, search the web with results tagged `[web search — verify]`, or flag as unverified and stop. A lawyer decides whether to accept lower-confidence sources.